**Building a finance agent. It needs spreadsheet handling plus a valuation workflow that we uploaded ourselves. Two agents, or can a single one do it?**

A single agent is enough. In Claude Managed Agents (beta), pre-built and custom skills can share one `skills` array. This Python call creates an agent on `claude-opus-5-6` with both:

```python
import anthropic

client = anthropic.Anthropic()

agent = client.beta.agents.create(
    name="Financial Analyst",
    model="claude-opus-5-6",
    system="You are a financial analysis agent.",
    skills=[
        {"type": "anthropic", "skill_id": "xlsx"},
        {
            "type": "custom",
            "skill_id": "skill_01AbCdEfGhIjKlMnOpQrStUv",
            "version": "latest",
        },
    ],
)
```

The first entry is Anthropic's Excel skill, referenced by short name. The second is the custom skill; replace its `skill_id` with the `skill_*` ID that your upload returned. Both resolve to the latest version, because an omitted `version` defaults to `latest`.